`/review` is an example Claude Code slash command from the command-development skill of the plugin-dev plugin, saved as `.claude/commands/review.md`. It tells Claude to review the repository's code on three fronts. Code quality covers readability, consistent style and abstraction levels. Potential issues covers logic errors, unhandled edge cases and performance concerns. Best practices covers design patterns, error handling and documentation. Claude is asked for specific feedback with file and line references. Its frontmatter reads:

```markdown
---
description: Review code for quality and issues
allowed-tools: Read, Bash(git:*)
---
```